**Q: When the API behind my MCP server returns a 429 or times out, what should the error say?**

It should say how to recover. The mcp-builder skill's Node/TypeScript guide for MCP SDK v2 (anthropics/skills) maps upstream HTTP statuses and timeouts to such messages, using a function called `httpErrorMessage` in its complete example. One of them reads "Rate limit exceeded. Wait a minute before making more requests." The API helper throws an `ApiError` when the response is unsuccessful:

```typescript
if (!response.ok) throw new ApiError(response.status);
```

`ApiError` takes its message from `httpErrorMessage` and keeps the HTTP status, so a caller can treat a 404 differently from a 401 or a 429.